**When does attaching a Git repo make sense in self-hosted Claude Managed Agents?**

I have two jobs in mind. One is fixing failing tests in our codebase. The other is working through a folder of loose files that were never committed anywhere. Should both go through Git?

**Answer:** Only the first one fits. Git repositories suit self-hosted Claude Managed Agents in two situations: when you want an agent to review your code or answer questions about it, and when you want the agent's changes on a branch that your team can review. Fixing tests matches the second, since the work lands on a branch for your team to inspect. For the loose files, which aren't in a repository, move the data in and out of the session instead.